A museum's cataloguing agent works through item after item in one session, searching the collection database each time, and its prompt keeps swelling. The developer has time to try one fix and wants to know where to begin.

Anthropic compared three context lifecycle levers on the long variant of a triage agent job, on Claude Sonnet 5 on August 19, 2026, with three runs per setting. The baseline used prompt caching and input trimming only and cost $1.09 USD a run.

The prune, which rewrites oversized search results, cost 39% less. Compaction, triggered at 80,000 input tokens, cost 32% less. Context editing, which cleared tokens while keeping the three most recent tool uses, cost 4% more, counted as no change because it is under 10%.

The prune and compaction are the candidates to test. On Anthropic's short 20-issue job, no lever paid off.